**Is bumping `max_tokens` for the new tokenizer enough?**

*I heard Claude Haiku 5.5 counts roughly 30 percent more tokens than Haiku 4.5, so I scaled my limit up. Anything else eating into it?*

Yes, thinking. A limit tuned for Claude Haiku 4.5 faces two pressures on Claude Haiku 5.5. Equivalent output takes more tokens under the newer tokenizer, so it might be cut off. Separately, adaptive thinking is on by default and counts toward `max_tokens`, so a request with a small limit can end with `stop_reason: "max_tokens"` before producing any text. Scaling for the tokenizer addresses only the first. For the second, raise the limit further to leave room for thinking, or pick a lower effort level in `output_config.effort`.